**The `name` field of a declared MCP server**

The `name` of a Model Context Protocol (MCP) server in an agent's `mcp_servers` array has two uses in Claude Managed Agents (beta). It is the value that the matching `mcp_toolset` entry in the `tools` array gives as `mcp_server_name`. It is also surfaced on MCP tool events in the session event stream. A server declared with `"name": "github"` pairs with this toolset entry:

```json
{ "type": "mcp_toolset", "mcp_server_name": "github" }
```